**I pressed Ctrl+B in Claude Code to background a command and nothing happened. I'm in tmux, if that matters.**

It does matter. In Claude Code, `Ctrl+B` moves a regular Bash tool invocation to the background, but if you use tmux you have to press `Ctrl+B` twice because of tmux's prefix key. A single press outside tmux is enough.

The shortcut is one of two ways to get a background command. The other is to ask for it in your prompt, for example "run the test suite in the background," and Claude Code starts it that way. If the double press still fails, check whether background commands are turned off: setting `CLAUDE_CODE_DISABLE_BACKGROUND_TASKS` to `1`, or starting in bare mode, removes the `Ctrl+B` shortcut.